**Q: I've always budgeted Claude cache reads at a tenth of the input price. Is that still the right figure for estimating what a cache miss costs?**

No single figure covers all models. A write to the 5-minute prompt cache costs 1.25x the input price, but the read price varies, so the write-to-read ratio does too. At list prices:

| Model | Cache read | 5-minute write vs. read |
| --- | --- | --- |
| Claude Fable 5.2, Claude Mythos 5.2, Claude Fable 5.1, Claude Mythos 5.1 | 0.025x input | 50 times |
| Claude Opus 5.5, Claude Sonnet 5.5 | 0.05x input | 25 times |
| Claude Haiku 5.5 | 0.1x input | 12.5 times |

Your one-tenth figure fits Claude Haiku 5.5. On the other models listed it overstates the read price and understates how much an invalidated prefix costs relative to a hit.